**Chat and Cowork unified (organization setting)**

Chat and Cowork unified is found in Organization settings > Capabilities on Claude Enterprise plans. It turns on the new unified Claude experience, in which chat and Cowork become one conversation on web, desktop, and mobile, for the organization. An Owner or Primary Owner makes the change, and changes to the setting are recorded in the activity feed. The experience isn't available yet for organizations using zero data retention (ZDR), the HIPAA-ready configuration, or customer-managed encryption keys (CMEK).